After saving new JSON in the Enterprise Admin Console, Henrik messages a developer at his publishing company: "Can you tell whether anything arrived?" The developer doesn't know where to look.

Henrik's JSON sets `hooks` and `statusLine`, the two console settings that run commands on the developer's computer in Claude Code 2.1.336 or later. The developer should start Claude Code again and run `/status`. The **Managed settings (remote)** row names which of the two settings Claude Code took from the console's JSON.

Seeing `hooks` in that row proves delivery but doesn't prove that the hooks loaded. The row names `hooks` even if Claude Code couldn't read them. In that case the settings error shown at the start says so, and Henrik should ask the developer whether such an error appeared.